# The MCP Security Interest Group: from first charter to routing group

The Security Interest Group is one of the community groups around the Model Context Protocol (MCP). Its charter records two dated events that explain how the group works.

The first was the initial charter, dated 2026-06-13. The second came on 2026-08-26, when the group was restructured as a routing group. That change traced to a core maintainer meeting and was recorded in discussion #3316 of the `modelcontextprotocol/modelcontextprotocol` repository on GitHub. It also altered the meeting format: the biweekly office hours were replaced with a monthly call driven by an agenda, together with a digest.

Routing means that the group receives security topics raised on Discord or GitHub and hands each one to its owner, such as the Authorization IG, the Transports Working Group, the Registry Working Group, the Tool Annotations IG or the SDK maintainers. Two monthly activities support that role.

The forum call is the meeting. Its 45 minutes are spent on triage and routing of whatever is on the published agenda, and on scoping proposals for Working Groups.

The digest is a summary and has no duration attached to it. Issued monthly, it covers three kinds of content: the items that were routed, the topics that remain open, and advisories.

A contributor who wants to take part in deciding where a security topic goes should therefore look to the forum call, and one who wants an overview of routed work and open questions should look to the digest.